The organization that offers a product is best placed to understand how its end users may interact with it. For that reason, Anthropic expects organizations that let minors interact directly with products built on its API(s) to add safety features fitted to their unique use cases. This expectation appears under the heading "Additional Technical Measures" in Anthropic's guidelines on serving minors.